# Which package owns which name: imports for tracing Claude API calls in Go

Go code that traces Claude API calls with OpenTelemetry draws on four OpenTelemetry packages. Knowing which package supplies each identifier settles "undefined" errors in a copied tracing snippet.

```go
import (
    "go.opentelemetry.io/otel"
    "go.opentelemetry.io/otel/exporters/stdout/stdouttrace"
    "go.opentelemetry.io/otel/propagation"
    sdktrace "go.opentelemetry.io/otel/sdk/trace"
)
```

| Identifier | Import |
|---|---|
| `otel.SetTracerProvider`, `otel.SetTextMapPropagator`, `otel.Tracer` | `go.opentelemetry.io/otel` |
| `propagation.TraceContext`, `propagation.HeaderCarrier` | `go.opentelemetry.io/otel/propagation` |
| `stdouttrace.New`, `stdouttrace.WithPrettyPrint` | `go.opentelemetry.io/otel/exporters/stdout/stdouttrace` |
| `sdktrace.NewTracerProvider`, `sdktrace.WithSyncer` | `go.opentelemetry.io/otel/sdk/trace`, aliased as `sdktrace` |

The `stdouttrace` package builds the exporter, the component that outputs spans (records of single operations). To see Anthropic Go SDK spans on the console, a program creates the exporter and handles the error returned alongside it:

```go
exporter, err := stdouttrace.New(stdouttrace.WithPrettyPrint())
if err != nil {
    panic(err)
}
```

The `propagation` package appears in two kinds of program. One that uses the Anthropic SDK passes `propagation.TraceContext{}` to `otel.SetTextMapPropagator`, a single line that touches both the `otel` and `propagation` imports. One that reaches the Claude API without the SDK, over raw HTTP or through some other client, uses both `propagation` types together to copy the active span's trace context into the outgoing headers:

```go
propagation.TraceContext{}.Inject(ctx, propagation.HeaderCarrier(req.Header))
```

Here `ctx` holds the active span and `req` is the request about to be sent. The injected headers link the Claude API spans to the program's own trace even though no SDK is involved.